**Why would `diagnostics` come back as an object with an empty reason inside?**

*New here. I sent the previous response's ID to find out why prompt caching missed, and this is all I got:*

```json
{"cache_miss_reason": null}
```

The answer wasn't ready yet. Cache diagnostics on the Claude API compares your request with the earlier one, and this value means that the comparison was still running at the moment the response was serialized. It can happen when the response starts very quickly.

Draw no conclusion from it, since it shows neither a match nor a change. Treat the turn as inconclusive, pass this response's `id` as `diagnostics.previous_message_id` on your next request, and check the result of that turn.